`inference.credentials.exchange.token_url` and `inference.credentials.exchange.grant_type` are both required when a self-hosted Claude Managed Agents server exchanges a signed assertion from its HTTP callback for a model gateway token. The first is the OAuth token endpoint where the exchange happens. The second is the `grant_type` that the server sends. They apply only with `inference.credentials.supplier: oauth_exchange`.

```yaml
inference:
  credentials:
    exchange:
      token_url: "https://auth.example.com/token"  # stand-in URL
      grant_type: "urn:ietf:params:oauth:grant-type:jwt-bearer"
```